**Code Mode additions in Claude Code 2.1.339**

Code Mode in Claude Code gained three capabilities in version 2.1.339, released on December 7, 2026. The first was the Remote Control feature. The other two were slash commands, which became available in Code Mode in that same release:

```
/background
/fork
```